A response as small as `{ "input_tokens": 14 }` gives one total for everything submitted: system prompt, messages, tools, images and PDFs together. To obtain it from the Claude API, a developer reuses the structured inputs already built for creating a message. A few inputs don't carry over. Pictures and PDF documents need base64 data in place of a `url` or `file` source, while the MCP connector and all server tools but the advisor tool cause an error. The endpoint that returns this total is token counting, `messages/count_tokens`.